Lovable's testimonial on the Claude Platform page said that Claude Opus 5.5 means faster builds with the same quality for Lovable builders, whether they start from scratch or work on a live app. It described the model as gathering context once, making fewer and more complete edits, and not getting stuck retrying. The model finishes in a third to half fewer steps and uses significantly fewer tokens, the testimonial said.